**Timeline: what changes at each step of a Claude Tag Bundle's life in one Slack channel**

This walkthrough follows one Bundle and the channel `#release-desk` through five requests to the Claude Tag API, a beta available to Claude Enterprise organizations only.

**Monday, attach.** The Bundle is attached to the channel. The channel's own settings are untouched. An admin who reads them afterward finds none of the Bundle's instructions there, and reading what applies in the channel doesn't reveal them either.

**Monday, attach repeated by mistake.** The response is `200` with the Bundle target (the record of this attachment) that the first request created. There is still one attachment, since a Bundle and a channel can be paired at most once.

**Wednesday, edit.** Update Bundle receives new text in `instructions` (`Instructions` in C# and Go) and stores it exactly as sent, without trimming. A session that was already running continues with the earlier instructions. Had the request left the field out, the stored text would have stayed as it was.

**Friday, detach.** The attachment ends, and the channel's settings are again unchanged.

**Friday, detach repeated.** This time the repeat is an error: `404`.

Two situations would have stopped the timeline on Monday. If an on-call setup managed `#release-desk`, the attach would have returned `400`, and so would any detach. If the Bundle were the on-call Bundle, both requests would have returned `400` regardless of the channel. The attach and detach rules are the same when the Bundle is attached to a Slack workspace.